Claude Opus 5.5 charges $0.20 per million tokens for cache reads, meaning input that is read from a cache instead of being processed as fresh input. Anthropic describes this as a 60% drop from Claude Opus 5. The $0.20 rate belongs to Opus 5.5 specifically: the price of a cache read differs by model, so it should not be assumed for any other Claude model.